# Welcome note for a new engineer: Resumable Messages basics

Hi, and welcome. Part of your work will touch Resumable Messages, the Claude Platform feature that lets a response pause and then be continued by a later request. Here is what I wish I had known on day one.

**It's a beta.** The beta header is `resumption-2026-10-08`. Use of it falls under our agreement with Anthropic (the Commercial Terms of Service are one example of such an agreement) and under the Beta Services section of the Service Specific Terms. Once a request enables the feature, every response carries `stop_details`, and a pause can happen whether or not we stream.

**One field answers "can we continue?"** Look at `stop_details.resumption`. When it reads `{"type": "available", "token": "..."}`, the turn is resumable. You may also meet `unavailable`, or `available_on_other_model` after a refusal. More types can be added, so test for `available` and don't reason by ruling out the others.

**Check the model ID first.** These are supported:

- Opus: claude-opus-5-6, claude-opus-5-5, claude-opus-5, claude-opus-4-8
- Sonnet: claude-sonnet-5-6, claude-sonnet-5-5, claude-sonnet-5
- Haiku: claude-haiku-5-5
- Fable: claude-fable-5-2, claude-fable-5-1, claude-fable-5
- Mythos: claude-mythos-5-2, claude-mythos-5-1, claude-mythos-5

**Then check the platform.** The beta runs on the Claude API, Microsoft Foundry, Claude Platform on AWS, Claude Models on Google Cloud (both the Anthropic managed and the Google managed option), Amazon Bedrock and Amazon Bedrock (bedrock-runtime). The two Bedrock options come with limits. Neither offers the feature in AWS GovCloud, and bedrock-runtime supports it through InvokeModel only, so Converse calls can't use it.